A release engineer has to bump the same dependency in a long list of repositories, opening one pull request after another. Halfway through, she asks whether any company applies a change like this everywhere in one go.

Spotify does, according to Anthropic's case study on the company. In 2022 Spotify introduced Fleet Management, a framework for applying code changes across dozens, hundreds or thousands of repositories at once. It built on Backstage, Spotify's homegrown internal developer portal, which standardizes how components are built and makes ownership clear.

The framework became a major channel for change. At the time of the case study, around half of Spotify's pull requests were being driven through Fleet Management. It was also the infrastructure into which Spotify integrated the Claude Agent SDK in July 2025.